**Q: I'm new to the claude-for-manufacturing plugin and I keep seeing rows marked `proposed_normalization` or `unmatched` in the consolidated dataset. How do the skills count those?**

A `join_status` of `proposed_normalization` marks a row that matches only once a proposed fix is approved, and until then it is not joined. No total treats it as matched. Any figure that would use it is shown as provisional, with both spellings and the fix awaiting a yes.

For `unmatched` rows, look at `mismatch_class`. Class 1 is an orphan, which the consuming skill names in its output. Class 7 is a date-window mismatch and is not an orphan, as in this `production_output` row from the contract's example:

```
Fairview,mes_export,prod-output-20260901.csv:88,2026-09-01T09:10:00-04:00,
unmatched,7,WO-88231,WO-88231,PN-4402-A,PN-4402-A,,120,3,each,1
```